**Permission matrix: what the Plugins API can do to each kind of plugin**

Two properties decide which operations the Claude Enterprise Plugins API allows on a plugin: who owns it and where its marketplace gets its content.

A marketplace is a container of plugins. The organization owns its marketplaces, and members can each have personal ones; a plugin's `owner.type` is `organization` or `user` accordingly. The marketplace's source is either `manual`, meaning plugins are uploaded, or one of `github`, `gitlab` and `public_git`, meaning they are synchronized from a Git repository that the owner connected. Uploads to a `manual` marketplace happen in claude.ai, and only organization marketplaces also accept them through the API.

| Owner and source | Upload a version | Choose the served version | Delete |
| --- | --- | --- | --- |
| `organization`, `manual` | Yes | Yes | Yes |
| `organization`, Git | No | Yes | No |
| `user`, `manual` | `403` | `403` | Yes |
| `user`, Git | `403` | `403` | No |

The served version is the version that members are given.

The Git rows block uploads and deletes for one reason: the next synchronization would reverse the change. Adding or removing content there means editing the repository.

Access control also splits by owner. Installation settings govern who can use an organization-owned plugin, and the API can read, set and remove them. Shares govern who can use a member-owned plugin. The API reads them with `GET /v1/organizations/plugins/{plugin_id}/shares`, but only the owning member manages them, in claude.ai, and that member alone picks the served version there. An integration can still read a member-owned plugin's details and download its files.